When a binder candidate fails a check and is dropped, it still appears in the report. A table names the candidate, identifies which check it failed, gives the number, and records what took its place. In the markdown dossier defined by the binder-gauntlet skill, part of the anthropics/life-sciences repository on GitHub, that table carries the heading "Candidates set aside".